A project manager at a small sponsor is scheduling review time and needs a rough idea of how long the chapter on the study treatment will run. The clinical-trial-protocol skill in the anthropics/healthcare repository sets length targets in its Step 3 instructions. Section 6, Study Intervention, has a target of about 1,000 lines, and the instructions note that this section varies with the complexity of the intervention. Within it, subsection 6.1, Study Intervention(s) Administration, has a target of 300 lines. Subsection 6.1 comes in two separate versions, one for devices and one for drugs/biologics, each set at 300 lines. The manager can plan around roughly 1,000 lines for Section 6, treating that figure as a target that shifts with how complex the intervention is.